Guests at a ski resort type questions into a lobby kiosk backed by Claude Fable 5.2. Most answers are one line, such as whether a lift is open, and what bothers guests is the blank pause before any text shows. The same kiosk also writes long, day-by-day trip plans.

Fast mode on Claude Platform, requested with `speed: "fast"` in the Messages API, helps with only one of these two waits. It raises output tokens per second (OTPS), the rate at which the reply is written, by up to 2.5x at premium pricing. It does not improve time to first token (TTFT), the delay before the reply begins.

The pause before a one-line answer therefore stays as it is, while the trip plans get written more quickly once they start. Fast mode is compatible with streaming messages, and a streamed reply is where the OTPS gain is most visible.